Priya, a backend developer, wants to run Claude Managed Agents sessions on her own Linux laptop, but the launch script quits before it polls for any work. She is using the `openshell/` self-hosted sandbox demo in the anthropics/claude-quickstarts repository, which runs each session in an NVIDIA OpenShell sandbox. Its `start.sh` says `no OpenShell gateway answered`, meaning that `openshell sandbox list` failed. Running `openshell status` shows why.

If it prints `No gateway configured.`, the CLI has no gateway registered, and she adds one:

```
openshell gateway add https://127.0.0.1:17670 --local --name openshell
```

If a gateway is registered but doesn't answer, she restarts it and reads its log:

```
systemctl --user restart openshell-gateway
journalctl --user -u openshell-gateway
```

On macOS the restart command is `brew services restart openshell`. A gateway restart stops every running sandbox, so it belongs at a time when no session is live.